**Q: Say one of the pre-write checks fails in morning-plant-pulse. I'd expect to still get the short page, maybe with a warning on it. Is that how it goes?**

It isn't. In the Claude for Manufacturing plugin's morning-plant-pulse skill, any failed check means the short Operations page, the per-day file `operations-short-<site>-<day>.html`, is not written at all. One failure is enough, whether it is a printed number that isn't a figures row, draft wording, or decisions in the wrong order. The skill has Claude's reply say that the short page was not written and why, so the explanation arrives in the reply and not on a page.